A freelance developer wants to watch an agent repair a bug from start to finish, but she would rather try it on a sample than on a client's codebase. She needs something small that is already broken.

The sentry-autofix quickstart in anthropics/claude-quickstarts, which has a Claude Managed Agents session turn a Sentry error into a pull request, includes `demo-app/` for this purpose. It is a small Express checkout service with a real bug: any cart without a coupon code returns a 500. The quickstart's `CLAUDE.md` walkthrough covers publishing `demo-app/` to a repository of her own and connecting it to Sentry. In the guided setup, Claude later finds the demo issue's short ID, the identifier that `npm run fix` takes to fix one issue.